**Q: Claude Tag says our Slack app is missing a permission. My usual habit with Slack apps is to remove them completely and add them back clean. I should uninstall Claude first, right?**

No, leave it installed. When a Slack workspace admin reinstalls or re-approves the Claude Slack app to grant missing permissions, the reinstall goes over the existing app, and your settings carry over. Open Claude for Slack (https://claude.com/claude-for-slack), click **Add to Slack**, and approve the consent screen that lists the permissions being added. The same advice applies whether you're clearing the "installation is out of date" reply to `@Claude connect` or the error about the missing `users:read` permission. Clearing Slack's **Unapproved permissions requested** message doesn't require uninstalling either.